**Is there a self-serve signup for self-hosted Claude Managed Agents? Just joined a company that supposedly uses it and I don't know where to begin.**

Access is something you request from your Anthropic account team, and that covers the download of the release archive as well.

Since your company may already be set up, try this first: sign in to the Claude Console at https://platform.claude.com and switch to the organization that has access. If none of your Claude Console organizations has it, contact the account team. You need the archive before you can start the Docker Compose stack. If a coding agent is doing the setup for you, download the archive yourself and tell the agent where it is, because only you can download it.